Creating a new call list in the Zoom Auto Dialer API is done with `POST /dialer/call-lists`, an operation identified as `CreateCallList`. Seeing the existing call lists uses a GET request to that same path, `GET /dialer/call-lists`, identified as `ListCallLists`. The Zoom plugin for Claude records both in its Auto Dialer endpoint inventory, with the summaries Create Call List and List Call Lists.